**No page returned, although the fetch tool is switched on**

An agent in Claude Managed Agents is asked to read a product's changelog URL and gets nothing back. Its toolset config looks correct:

```yaml
configs: [{name: web_fetch, enabled: true}, {name: web_search, enabled: false}]
```

The next place to check is the environment. With `limited` networking and no hosts listed, neither `web_fetch` nor `web_search` returns a page or search result. Naming the changelog's site in `allowed_hosts` addresses that cause.